**`permission_policy` in `mcp_set_servers`**

`permission_policy` is a per-tool value that version 0.2.111 of the Claude Agent SDK for TypeScript allowed on server entries in the `mcp_set_servers` control request. The addition covered remote MCP (Model Context Protocol) server entries, meaning those using http or sse. The values given for each tool are applied to the session's allow/deny rules.